**Questions and answers on vendor neutrality in the small-business plugin**

*Whose rule is it, and what does it cover?*
The file `shared/connector-neutrality.md`, in the small-business plugin of the anthropics/knowledge-work-plugins repository, says the rule is Anthropic's positioning for the plugin and not a house preference. It reaches every skill, command, reference file and onboarding flow. The tools an owner already has decide what gets called, and choosing a vendor for the owner is never the plugin's job.

*If the plugin is neutral, why does it have a file about QuickBooks?*
Technical notes on one vendor are permitted. `shared/quickbooks-report-traps.md` documents how that connector really behaves, which the rule calls a gotcha and not a preference. Notes of this kind carry a connector-specific label, and other connectors get sibling files as their traps come to light. A worked example may likewise show a vendor's tool in use, but "let's connect QuickBooks first" offered as advice breaks the rule.

*Why is Salesforce not connected through the plugin manifest?*
Salesforce's Headless 360 server has a per-org address and OAuth client, so the owner adds it as a custom connector. From then on it is a peer of the other CRMs.

*What is the manifest for, and why do duplicates appear?*
The manifest, `.mcp.json`, declares the connectors in the router map so that Cowork's plugin page can list them. Cowork registers each under the plugin's name, as in `small-business:hubspot` or `small-business:trello`, and does not always merge it with the owner's own connection. An authorized `Trello` can sit beside an unauthorized `small-business:trello`. Showing a single entry is a platform behaviour that the plugin cannot change.